**How members add their own skills in Claude for Government**

Members of a Claude for Government agency can, by default, make or upload their own skills in Claude for Microsoft 365 and in Claude Desktop 1.25927.0 or later. The Claude Desktop entry points are **Create a plugin** and **Upload plugin**. As long as the separate switch **Let members add their own plugins** is off, those two add nothing but skills. Administrators control the ability with **Let members create skills** on the **Config** page, and skills made earlier continue to work.